**When is it safe to archive the old default workspace?**

*I saved a new default workspace for our Linked billing app and refreshed tokens immediately. Can I archive the old one now?*

Not yet. The default workspace is where requests with customers' own access tokens run in Claude Platform's Linked billing beta. A saved change takes a few minutes to reach `auth.claude.com`, and a refresh during that wait can return tokens that still run in the earlier workspace. Archiving that workspace revokes its customers' OAuth tokens.

Wait a few minutes, then refresh every customer who has a refresh token. Have customers without one approve again with the same scope. Archiving comes last, only if you no longer need the workspace, and it can't be undone.